An engineer on a chess-coaching site rolls out a configuration update while several long game analyses are paused. The update touches `thinking.block_binding`. Some paused analyses continue normally, and others return `resumption_request_changed`.

The site uses Resumable Messages on Claude Platform (beta, header `resumption-2026-10-08`), where a resumption token lets a new request continue a stopped turn. `thinking.block_binding` is one of the settings that a resuming request may change, but such a change can alter which blocks Claude sees. The error comes when two conditions hold together:

1. The change does alter the blocks that Claude sees.
2. The token came from a stop at `max_tokens` or at the server timeout.

To avoid it, the engineer can save the setting with each paused turn, reuse the saved value when resuming from those two stops, and apply the new value to new turns.